**Identifier kinds in the `sources` schema**

The `sources` schema of `anthropic_beta_claude_tag_slack_channel`, a Claude Tag resource in the Anthropic Terraform provider (public beta), reports the settings level each value comes from and uses two kinds of identifiers. The channel and parent channel levels use `slack_channel_id`, and the workspace level uses `slack_workspace_id`. Slack's own `channel_id` and `workspace_id` appear inside `slack_grid_channel.slack`.

```text
slack_channel.slack_channel_id          prefix slch_
slack_parent_channel.slack_channel_id   prefix slch_
slack_workspace.slack_workspace_id      prefix slws_
slack_grid_channel.slack.channel_id     prefix C or G
slack_grid_channel.slack.workspace_id   prefix T
```